**Which header carries which date when listing Bedrock sessions**

Two dated values appear in the example request that lists Claude Managed Agents sessions on Amazon Bedrock, and they belong to different headers. The value `managed-agents-2026-04-01` names the Managed Agents beta and goes in `anthropic-beta`. The bare date `2026-10-21` goes in `anthropic-version`. As HTTP header lines for the beta List Sessions (Amazon Bedrock) endpoint, they look like this:

```
anthropic-version: 2026-10-21
anthropic-beta: managed-agents-2026-04-01
```

The endpoint marks each of these headers as optional, though the example includes the pair.